Marcus, an account manager at a print shop, stars messages he means to answer and then forgets them. He wants a visible nudge when he stars something from his boss or a client, and silence when he stars a lunch menu.

The email-agent demo in anthropics/claude-agent-sdk-demos covers this with the `email_starred` event, which is triggered when an email is starred. A listener is a TypeScript file exporting `config` and `handler`, and for this event the handler receives the `Email` object and a `ListenerContext`. The example `starred_follow_up` lowercases the sender, stops unless it includes "boss" or "client", and otherwise sends a high-priority notification:

```typescript
export const config: ListenerConfig = {
  id: "starred_follow_up",
  name: "Follow Up on Starred Emails",
  enabled: true,
  event: "email_starred"
};

export async function handler(email: Email, context: ListenerContext): Promise<void> {
  const from = email.from.toLowerCase();
  if (!from.includes("boss") && !from.includes("client")) return;

  await context.notify(`Starred important email from ${email.from}`, { priority: "high" });
}
```

Marcus's developer would replace those two words with text found in his contacts' addresses.